**`ids[]` and unresolved file IDs**

`ids[]` is the query parameter for checking specific file IDs with the Claude Files API list endpoint. It doesn't raise an error for an ID that fails to resolve to a file in your workspace. The API leaves that ID out of the response's `data` field instead. Finding the omitted IDs takes a comparison on your side between the IDs that came back and the IDs that you requested.